Browser devtools inside the Office taskpane are the tool for debugging a CORS failure in the Claude Office add-in. On Windows they open with right-click → Inspect, and on Mac the admin attaches through Safari's Develop menu. The request to examine is found in the Network tab. A CORS block appears there as a failed request with no response body, accompanied by a console error that names the origin.